An IT lead at a game studio changed a setting about permanent approval for tools that write data, then opened a local Code session in Claude Desktop on 3P to test it against the studio's build-server tools. The prompts looked exactly as before.

That result is expected. The key he changed, `mcpWriteToolsAlwaysAllowEnabled`, doesn't apply to most tools in local Code sessions, the Claude Code sessions that run on the user's own device. In Claude Desktop 20.12914.0 or later, it applies there to the write tools of the built-in Microsoft 365 connector, so those are the tools to test it with.

To change the prompt for the build server's MCP tools, he can set `mcpPersistentAlwaysAllowEnabled` to `false`. That key does apply to Code sessions and replaces **Always allow** with **Allow for this session**, though allow rules already saved and hooks keep working.